**An intern ran `.archive()` on our production vault in Claude Managed Agents. What's the call to bring it back?**

No such call exists. Claude Managed Agents has no unarchive operation for any resource, so the archive is permanent and that vault is now read-only. The same happens to an archived agent, environment, session or credential.

To keep this from recurring, treat `.archive()` as an irreversible action instead of a tidying step. It shouldn't be used as cleanup on a session, or on a production agent, environment, vault or memory store. Archive or delete a resource only when the person who owns it has explicitly asked for that.